A construction estimating tool asks Claude for a client-ready quote as a PDF. The reply says the quote is finished, yet the developer cannot find the document anywhere in the reply text and starts wondering whether to have Claude print the contents for the app to rebuild.

No rebuilding is needed. Agent Skills, which are folders of instructions, scripts and resources that run through the code execution tool in the Claude Messages API, hand back documents by reference. Whenever a Skill creates an Excel, PowerPoint, PDF or Word file, the response carries a `file_id` attribute for it. The developer must then use the Files API to download the actual content. In the Python SDK, that call is:

```python
file_content = client.files.download(file_id=file_id)
```

For the quote, the request names Anthropic's `pdf` Skill in `container` and lists the code execution tool in `tools`, which every Skill requires.